# Pairing session: tuning one fallback entry

Two engineers are editing a Claude API request to `claude-opus-5-5` that uses server-side fallback, the beta (`server-side-fallback-2026-07-01`) that retries a refusal on a model listed in `fallbacks`.

**Ines:** The fallback model's answer ignored my thinking setting, yet the call succeeded.

**Tomas:** That's how a mismatch looks. If the fallback model doesn't support an effort or thinking value, that model's default applies and no error comes back. Set the field on the entry itself.

**Ines:** I copied the top-level object into the entry:

```json
{"model": "<permitted model>", "thinking": {"type": "between_tools"}}
```

Now I get a 400 saying `"between_tools" cannot be set on a fallback entry`.

**Tomas:** An entry's own `thinking` can't have that type. Leave `between_tools` on the request's top-level `thinking`, or give the entry a different type.

**Ines:** Could I paste in my other request fields too?

**Tomas:** Only five names are allowed there: `model`, `max_tokens`, `output_config`, `speed` and `thinking`. Anything that only the request can set produces `fallbacks.{index}: '{field}' is not a supported field`, and you have to take it out of the entry.

**Ines:** I changed `max_tokens` on the entry, which is allowed, and hit another 400.

**Tomas:** This one?

```text
the effective fallback request for '{entry}' is invalid with `fallbacks[].{field}` overridden: {reason}
```

The field name is fine. The API applied the entry's settings to the request, and the result isn't valid for that fallback model. Read `{reason}` and adjust the entry's field as it says.